An SDK maintainer in the Model Context Protocol (MCP) project liked the idea of handling routine administration herself, but worried that a do-it-yourself system would let anyone grant anything without sign-off. The success criteria of the MCP Infrastructure Working Group, which builds MCP's shared automation, address both halves. The group counts itself successful when maintainers and contributors can complete routine administrative tasks through self-service workflows, with approvals defined by project governance. Self-service changes how a request is carried out, while governance still defines who can do what. Setting governance policy, deciding who holds a role, and changing approval requirements are all out of scope for the group. If she wants a different approval rule, that is a governance matter; if she wants a smoother workflow, it belongs with the Infrastructure Working Group.